"Missing state guard" is one of three state-ordering gaps checked by the early reachability audit, stage 2 of the attack-surface-analysis skill in the Claude Security plugin for Claude Code. It describes a handler that is dispatchable in protocol states where its message is not valid, with nothing checking the state. A state guard is code that consults the state before a handler proceeds, and in this shape of gap no such check exists. The audit records the gap as a finding.